**Before the litigation-legal matter-workspace skill changes any files, what is Claude supposed to check, and does it ask me first?**

The skill's first instruction to Claude is to read the practice-level profile at `~/.claude/plugins/config/claude-for-legal/litigation-legal/CLAUDE.md` and confirm that its `## Matter workspaces` section is populated. That section is where the `Enabled` setting and the `Active matter:` line are kept. As for asking, the final instruction in the `matter-workspace` skill from anthropics/claude-for-legal is to "Show the user what changed and confirm before writing." Claude is therefore directed to present the change and get your confirmation before it writes to the files.